In 0.x of the `anthropic` Python SDK, the two accessors that expose the HTTP response disagreed about types. A raw call produced a `LegacyAPIResponse` whether the client was sync or async, while a streaming call produced newer classes. Version 1.x settles this in favor of the streaming side, so existing `.with_streaming_response` code stays as it is. The change lands on `.with_raw_response`, whose result is now an `APIResponse` for sync clients and an `AsyncAPIResponse` for async clients.